Sofia, a quality analyst at a utility company, wants to change which outcome labels are attached to the outage line. Some she handles individually, others come as a bundle, and a few outdated ones must come off.

In the Zoom Contact Center API these map to a queue's dispositions and disposition sets, each with its own path. GET lists and POST assigns at both:

```
GET|POST /contact_center/queues/{queueId}/dispositions
GET|POST /contact_center/queues/{queueId}/dispositions/sets
```

Unassigning uses DELETE with the ID of the item to remove:

```
DELETE /contact_center/queues/{queueId}/dispositions/{dispositionId}
DELETE /contact_center/queues/{queueId}/dispositions/sets/{dispositionSetId}
```

The Zoom plugin's Contact Center reference in anthropics/knowledge-work-plugins names the operations `getQueueDispositions`, `assignQueueDispositions` and `deleteQueueDisposition` for single dispositions. For sets, the names are `getQueueDispositionSets`, `assignQueueDispositionSets` and `deleteQueueDispositionSet`. Sofia's developer picks the path by whether the item is one disposition or a set.